# Troubleshooting: "Remote Control disconnected" or "Can't reach" in Claude Code

**Applies to:** Remote Control, the Claude Code feature that lets you continue a session running on your computer from another device.

**Symptom:** At claude.ai/code or in the Desktop app, you see **Remote Control disconnected** or a **Can't reach** message.

**Meaning:** Your browser or app is no longer in contact with Claude Code on your computer. Don't conclude that the task stopped, or that it is still going. Neither message reveals whether Claude or a subagent you were following is still at work.

**Diagnosis:** Go to the computer that hosts the session and see which of three states Claude Code is in.

1. **An interactive session displays `Remote Control disconnected`.** That line gives a reason, and the reconnect steps depend on it. For example, when an interactive session disconnects with `could not reach the Remote Control server for about 30 minutes`, run `/remote-control` to reconnect.
2. **Claude Code is running and no failure is shown.** For an interactive session, do nothing. It re-establishes the connection by itself once the machine is awake and online. If you launched server mode with `claude remote-control`, note that during an extended network outage Claude Code gives up after roughly 10 minutes and the server process exits. Restart the server in that case.
3. **Claude Code isn't running.** Start it again and bring the session back. Remote Control depends on a local process, so closing the terminal, quitting the Desktop app or VS Code that runs the session, or otherwise stopping `claude` takes the session offline.